**Q: How do I stop a Claude Agent SDK agent from writing files or running commands when all I want is for it to interview the user?**

Limit its toolset with the `tools` option. In the TypeScript Claude Agent SDK, passing this to `query()` leaves Claude exactly one tool:

```ts
tools: ["AskUserQuestion"],
```

`AskUserQuestion` is the tool through which Claude asks the user clarifying questions. Since no other tool is available, Claude can't take actions such as writing files or running commands, and asking questions is what remains.

The AskUserQuestion HTML previews demo in anthropics/claude-agent-sdk-demos uses this restriction for its branding assistant. It combines it with `permissionMode: "plan"`, which nudges Claude to ask before acting.